Section S1, titled "Practice shape and caseload", opens the solo path of `/cold-start-interview`, the setup skill in the litigation-legal plugin of Anthropic's claude-for-legal repository. It asks about five things: caseload size, matter mix (plaintiff vs defense, and practice areas), jurisdictions including federal where relevant, typical case duration, and capacity flags, meaning whether there is a point where the lawyer stops accepting cases. For matter mix, rough percentages or a sentence are enough. Case duration is useful to downstream skills for scaling effort and deadline horizons.